Claude Fable 5.2 and Claude Opus 5.6 match each other platform for platform in per-message effort support. This Messages API beta, which changes the effort level for later turns through a `system` message, is available for both models on the Claude API, Claude Models on Google Cloud (Anthropic managed and Google managed), Microsoft Foundry (hosted on Anthropic), Amazon Bedrock (`bedrock-runtime`) and Claude Platform on AWS. Two platforms list neither model: the Amazon Bedrock offering other than `bedrock-runtime`, and Microsoft Foundry (hosted on Azure).